**What does the On-Call Kit mean by "fail closed" versus "fail open" layers, and why should a responder care?**

The deploy-rollout triage reference in Anthropic's On-Call Kit (anthropics/oncall-kit) lists this among its expensive rules: "Enforcement layers fail closed, enrichment layers fail open." Failing closed means blocking when something goes wrong, and failing open means letting things continue. The practical warning is that fail-closed layers produce the most misleading errors in the chain, so the responder should name which dependency degraded. One fictional row in the file's correlation table shows the pattern: deploys stop fleet-wide while the deploy system is healthy, an org-wide policy or admission change falls in the same window, and an enforcement layer is rejecting what it used to accept. The advice there is to read the admission log for the named policy.